Family historians spend whole evenings questioning a genealogy site's research assistant, which is a Go backend calling Claude through the Messages API. To work out which traced calls belong to which chat, the developer logs the chat's ID with a timestamp and later matches those timestamps against the traces by eye.

The Anthropic Go SDK can tag the call itself with an OpenTelemetry conversation ID. The tag is a request option named `option.WithOpenTelemetryConversationID`, and it goes after `ctx` and `params` in the argument list:

```go
message, err := client.Messages.New(ctx, params, option.WithOpenTelemetryConversationID("conv_42"))
```

Passed this way, the option belongs to that one call. The backend therefore keeps its existing `client` and supplies a value each time, using "conv_42" on every message of one historian's chat and a different ID for the next person's chat.